Identical text can cost more tokens on Claude Fable 5.2 than on Claude Opus 4.6 or an earlier Opus model. A Go service with a spreadsheet of prompt sizes from Claude Opus 4.6 should therefore treat those figures as possibly too low and count the prompts again before changing anything else. With fresh counts in hand, it reviews any compaction triggers it has configured, along with its token limit field:

```text
Messages API   max_tokens
C#, Go         MaxTokens
Java, PHP      maxTokens
```